**Decision guide: how to leave an attached Claude Code background session**

In Claude Code's agent view (research preview, opened with `claude agents`), attaching opens a background session as a full conversation, and detaching leaves it. Several keys and commands get you out, so choose by where you want to land and whether the work should continue.

| Goal | Action |
| :- | :- |
| Go to agent view, however you attached | `←` on an empty prompt, or `/exit` |
| Go back to where you started | `Ctrl+Z` |
| Leave while a dialog has focus and ignores `←` | `Ctrl+Z` |
| Cancel a running response or `!` shell command and stay | `Ctrl+C` once |
| Detach with the interrupt key | `Ctrl+C` twice on an empty prompt |
| End the session from inside it | `/stop` |

The first two rows differ when you ran `claude attach <id>` from your shell. In that case `←` and `/exit` open agent view, while `Ctrl+Z` returns to the shell. If you attached from agent view, all three lead back there.

An open `/btw` overlay, which holds a side question, doesn't block `←` in Claude Code v2.1.257 or later. A side question that's still answering continues in your absence, and on your next attach the overlay reappears with the question or its answer.

No form of detaching stops the session. It keeps running after `←`, `Ctrl+Z`, `/exit`, double `Ctrl+C` and double `Ctrl+D`. This includes a `/loop` that's waiting for its next iteration: the loop stays alive, and that iteration starts on schedule without you.